**Two prerequisites for working with dreams**

Using Dreams on Claude Models on Google Cloud (Anthropic managed) depends on access to the feature and on an IAM role. Since Dreams is in research preview, access has to be requested. After that, a caller who only inspects dreams, through `GET /v1/dreams` or `GET /v1/dreams/{dream_id}`, is covered by `roles/claude.viewer`, which holds `dreams.list` and `dreams.get`. Starting a dream, cancelling one or archiving one calls for `dreams.create`, `dreams.cancel` or `dreams.archive`, available in `roles/claude.user` and `roles/claude.admin`.